A Safety Case response file is the JSON file that your team writes to its Case bucket to tell Anthropic what an investigation found. Enterprise Frontier Safeguards (beta) gives you 7 calendar days to respond to a Safety Case, which is a request to investigate a set of messages. The file counts if it is valid and you wrote it within those 7 calendar days. Anthropic reading it later, after the period has ended, doesn't make it late.